**How do I spot Claude Duet sessions in the Compliance API, and how complete are they?**

**Answer:** For Claude Enterprise organizations, the remote session endpoints return Claude Duet sessions, in beta, and you identify them by `product_surface` equal to `claude_duet`. Their transcripts are partial. The omitted content includes:

- Claude's side of voice calls
- Memory, internal tools, and the inputs and results of many other tools
- Helpline banners and election information banners
- Claude's earlier turns, when the session was moved from another product

That list is not exhaustive. If a moved session seems to lack Claude's early replies, or a tool call you expected is absent, the omission may come from these limits and not from your export code.